Three outcomes are possible when a platform tries to link an access record to one of its Enterprise Frontier Safeguards (EFS) customers. The record carries `user_profile_id`, which gives the customer. Or it lacks that field but has a message ID in `resource_details.id`, which the platform finds in its log. Or both are missing, and no customer is named. The platform does this tracing because customers don't receive Access Transparency records directly; they go to its Compliance API Activity Feed.